After renaming his café, Mateo has a new web address to point at his WordPress site and an old one to deal with. He asks the friend who helps with his computers whether any of this can be handled in a chat with Claude.

The WordPress plugin for Claude names connecting a domain among its jobs, and its Claude marketplace listing includes eight domain tools:

```
wpcom-attach-domain-to-site
wpcom-detach-domain-from-site
wpcom-domain-details
wpcom-domain-dns-public-check
wpcom-domain-dns-records
wpcom-domain-forwarding-delete
wpcom-domain-forwarding-list
wpcom-domain-forwarding-save
```

Going by the names, one pair attaches a domain to a site and detaches it, one tool covers domain details, two concern DNS (a public check and the records), and three delete, list and save domain forwarding. The plugin works with sites built on WordPress.com or through the Jetpack plugin.